# How to embed a Zoom meeting with Component View

These steps follow the `zoom-meeting-sdk-web` skill in the partner-built Zoom plugin for Claude. Component View is the embeddable, Promise-based option of the Zoom Meeting SDK for Web.

**1. Gather the prerequisites.** You need a Zoom app with Meeting SDK credentials from the Zoom Marketplace (marketplace.zoom.us), its SDK Key (Client ID) and Secret, a modern browser (Chrome, Firefox, Safari or Edge), and a backend auth endpoint that generates signatures. For JWT/signature generation, the skill refers you to the `zoom-oauth` skill.

**2. Import the SDK and create a client instance.**

```ts
import ZoomMtgEmbedded from '@zoom/meetingsdk/embedded';

const client = ZoomMtgEmbedded.createClient();
```

**3. Have the browser page fetch a Meeting SDK signature from your backend.** The join call takes the signature as an argument.

**4. Optionally, run a preflight gate.** For unstable first-join environments, the skill describes running Zoom Probe SDK diagnostics on permissions, device and network before `client.join()` (or before `ZoomMtg.init()`, the Client View call). Apply a readiness policy of `allow`, `warn` or `block`, and go on to the join only for `allow` or an approved `warn`.

**5. Initialize, then join.** Both calls can be awaited, and `zoomAppRoot` is the DOM element that hosts the meeting. In minimal form:

```ts
await client.init({ zoomAppRoot });
await client.join({ signature, sdkKey, meetingNumber, userName, password });
```

**6. Shape the result.** Apply layout, style and customize options around the embedded meeting container.